Priya leads a small data team and has been asked to let colleagues get their own numbers by asking an AI model. Before designing anything, she wants to read how a company that builds these models handles the job internally, and where its advice comes from.

Anthropic published such an account on June 3, 2026: the Claude Code article "How Anthropic enables self-service data analytics with Claude". Its authors are Josh Cherry, Clement Peng, Johanne Jiao, Justin Leder and Chen Chang. They say their best practices for data teams working with large language models (LLMs) came from meeting with dozens of Anthropic's top Claude Code users and seeing many design patterns for analytics agents. The article covers three failure modes behind most errors, the agentic analytics stack Anthropic built against them, how it measures effectiveness, and a basic template for its skills.